**When Claude can't start a workflow from a file**

Read access decides which script files Claude can launch as a dynamic workflow in Claude Code: if the session isn't already allowed to read a file, Claude can't start a run from it. This comes up when the orchestration script, the JavaScript that coordinates the subagents, is kept somewhere other than the working directory. The fix has to come first. Grant access to the directory holding the script, either through a Read allow rule or with the `/add-dir` command, and then ask for the run.